**Finding missing caching with a Claude Code command**

Four caching gaps feature in a performance review prompt that Anthropic wrote as an example for Claude Code: static assets without cache busting, pure functions lacking memoization, no application-level caching layer, and missing HTTP caching headers. Claude is told to look for each of them in the code it is given. The prompt is a custom slash command from Anthropic's November 25, 2025 guide to CLAUDE.md files, and the four items form the "Caching" heading of `performance-optimization.md`.